Every command spoken to a smart-home assistant is supposed to end in an action, so its developer wrote the Messages API request to give the model no option to answer in words alone: it has to call one of the device functions. Swapping in `claude-sonnet-5-6` produces a 400 error.

That setup is forced tool use, which a request turns on by setting tool choice to `any` or `tool`. Claude Sonnet 5.6 takes only two tool choice values, `auto` and `none`, and a request with `any` or `tool` can be rejected. Code coming from Claude Sonnet 5, 4.6, 4.5 or 4, or from Claude Haiku 5.5 or 4.5, meets this as a breaking change.

Since the assistant still needs its tools, the developer switches the setting to `auto` and replaces the forced call with an alternative to forced tool use.